An IT lead at a hotel group is asked whether front-desk staff could reach HR records through Claude. His first question is about scope: would a receptionist suddenly see records that the HR system normally keeps from her, and whose login would the connection use?

UKG Bryte, the Claude marketplace plugin that brings an organization's UKG HR and workforce data into Claude, answers both points. It works with each user's own UKG sign-in, so the receptionist connects as herself. What she can see is bounded by the access she already holds in UKG; the plugin's listing puts it as "You see only what your UKG permissions allow." For the IT lead, this means the permissions set in UKG decide what each employee can view through UKG Bryte in Claude.